`client.messages.batches.cancel()` in the Anthropic TypeScript SDK cancels a batch in Claude's Message Batches API, the service that processes Messages API requests asynchronously. It takes the batch's ID and returns the batch object, whose `processing_status` is `"canceling"`. In this example, `messageBatch` is the object that was returned when the batch was created.

```typescript
const cancelled = await client.messages.batches.cancel(messageBatch.id);
console.log(`Status: ${cancelled.processing_status}`); // "canceling"
```